**`404` for Bundle and Bundle target IDs**

A valid Bundle ID (prefix `capp_`) returns `404` from the Claude Tag API, the beta API for Claude Enterprise organizations, when the Bundle doesn't exist or belongs to another organization. A well-formed request receives that `404` even when it contains other errors.

A valid Bundle target ID (prefix `btgt_`) returns `404` in three cases: the target belongs to another Bundle, it was detached, or the channel or workspace it names is no longer set up in Claude Tag.